**A refresh helper that always repeats the scope**

Refresh code that echoes the original `scope` on every call fails for billing connections in the Claude Platform OAuth beta, since their refreshes must omit that parameter. Two other situations end the same way: the app asks for a scope it isn't allowed, or `billing:attribution` has been taken off the app. In that last situation, attempting the exchange also spends the authorization code. The error that `auth.claude.com` returns for all three is `invalid_scope`.